`nc` is the one additional package that a custom sandbox image needs when it is used on Kubernetes with a self-hosted Claude Managed Agents server. The sandbox's startup checks call it. The build that you install must support the `-z` option, the `-w` option, and IPv6. It comes on top of the packages that every custom image carries: Git 2.38 or later, `curl`, `jq`, and ripgrep.